**Q: What safeguards does litigation-legal have around citations, privilege and sending things out?**

The README for Anthropic's Litigation Counsel Plugin (litigation-legal, in anthropics/claude-for-legal) describes one safeguard for each of those concerns. Citations are tagged by source, so you can tell which came from a research tool and which still need checking. Privilege markers are applied conservatively, with the stated aim that nothing is waived by accident. Consequential actions, which the README lists as filing, sending and executing, are gated behind explicit confirmation. These sit under the README's broader rule that every output is a draft for attorney review rather than a legal conclusion.